**People keep saying "progressive disclosure" in discussions of Claude API costs. What does it mean in practice?**

It is the principle for cutting input tokens: send the model what the task needs, and let the model fetch the rest. A large reference document can move behind a tool or skill so that sections are retrieved on demand. Rarely used tool definitions can load only when needed, through tool search with `defer_loading`. Large tables can be mounted with the Files API and processed by code execution, so only the answer enters context. It belongs among the free wins of cost optimization, the changes meant to lower spend without lowering output quality, but each technique has a condition under which you should skip it.